**How can I see which thinking blocks were dropped?**

*I'm new to preserved thinking on the Claude API. After I set `prefix_mismatch_behavior` to `"drop_block"` for Claude Opus 5.6, my "bound to a different conversation" errors went away. What did the API actually do, and is there a record?*

It discarded the invalid thinking blocks, meaning those that failed the prefix check on the content before them, and that allowed the request to succeed. The response carries the record: its `input_transformations` array has every block that the API dropped.

The setting's full path is `thinking.block_binding.prefix_mismatch_behavior`, and it requires the beta header `anthropic-beta: thinking-binding-controls-2026-08-01`. Keep in mind that the success has a price, since dropping thinking can raise cost and can affect latency and output quality.